# Troubleshooting: environment variables and settings that seem to disagree in Claude Code

**Symptom: a variable exported in my shell has no effect.**
Look for the same name in the `env` object of your settings files. An `env` value overwrites the shell export, and if several files define the variable, the file with the highest precedence wins. The exceptions are the variables Claude Code ignores in `env`.

**Symptom: my shell profile exports `CLAUDE_CODE_USE_VERTEX` and I want it cancelled.**
Give the provider variable an empty string in `env`:

```json
{
  "env": {
    "CLAUDE_CODE_USE_VERTEX": ""
  }
}
```

**Symptom: an `env` value is ignored in the Claude Desktop app.**
When the Claude Desktop app or a self-hosted environment runner starts the session, Claude Code disregards the `env` value for most variables that already have a value at session start. One route remains in Desktop's local **Code** tab sessions: managed settings from an admin source can override some of these variables, `CLAUDE_CODE_AUTO_COMPACT_WINDOW` among them. From Claude Code v2.1.314, they can also override some TLS trust variables, for instance `NODE_EXTRA_CA_CERTS`.

**Symptom: `NO_COLOR` or `FORCE_COLOR` in `env` didn't change how Claude Code looks.**
These two variables, when defined in `env`, are delivered only to subprocesses. Set them in the shell first, then launch `claude`, to affect Claude Code's own interface colors.

**Symptom: `"autoMemoryEnabled": true` is set, yet auto memory is off.**
A value of `true` is equivalent to omitting the key, so it cannot force auto memory on. Check whether the session was started with `--bare`, is in safe mode, or has `CLAUDE_CODE_DISABLE_AUTO_MEMORY` set. That variable beats the key for a single session whichever way it points, which also explains auto memory being on despite `false`.